**How to connect Claude to the Chatbase help desk**

The Chatbase plugin in the Claude marketplace is Chatbase's official customer support MCP server and connector for Claude, a service that exposes Chatbase operations as tools. It covers tickets, wrong answers, knowledge updates and the review of conversations, leads and calls. These steps focus on tickets.

1. **Have a Chatbase account.** The connector requires one.
2. **Pick a client.** Claude, Claude Code and any other MCP client all work. Because the server is remote, no installation is involved.
3. **Sign in with Chatbase.** Authentication uses OAuth 2.1, and no API key is needed.
4. **Choose permissions.** Access is set per resource. Read-only access is supported, and two kinds of action, delete and export, are off by default.
5. **Start working tickets.** Claude can search, read, create and update support tickets, reply to customers, add internal notes, and check teams and statuses.

Among the tools that the listing names, three concern tickets:

```
chatbase_list_tickets
chatbase_create_ticket_message
chatbase_update_ticket
```

Three more concern conversations:

```
chatbase_search_conversations
chatbase_export_conversations
chatbase_update_conversation
```

The listing also includes `chatbase_chat`, `chatbase_open_app` and `chatbase_whoami`.

The choice in step 4 shapes the work in step 5. A team that only wants Claude to read tickets and check statuses can use read-only access. Replying to a customer, adding an internal note and updating a ticket are changes to the workspace, so they call for more than read-only permission.